The Autonomous Coding Agent Demo is a minimal harness in Anthropic's claude-quickstarts repository that demonstrates long-running autonomous coding with the Claude Agent SDK, using an initializer agent followed by a coding agent. Its README, `autonomous-coding/README.md`, closes with a License heading. The whole text under that heading is one short statement: "Internal Anthropic use."